Amara is building an internal chart that shows, for each collector her company sends traces to, when workspaces joined or left its list. She needs two join keys: one for the collector and one for the workspace.

The Compliance API supplies both. A telemetry destination is an endpoint registered to receive telemetry, and list changes appear as two activity types that she can request together:

```http
GET /v1/compliance/activities?activity_types[]=platform_telemetry_destination_workspace_added&activity_types[]=platform_telemetry_destination_workspace_removed
```

Both types carry a `telemetry_destination_id` string (such as "tdst_01HX...") and a `workspace_id` string, the tagged ID (such as "wrkspc_01HX...") of the workspace put on the list or taken off it. Amara groups by the first field and labels by the second. Her loader should keep paging until `has_more` is `false`, because a page can hold fewer than `limit` activities while more remain.